**Keep only your organization ID and restrictions on disk: effect on sign-in**

With **Keep only your organization ID and restrictions on disk** turned on in the Enterprise Admin Console, the configuration copy on each device holds just the organization ID and restrictions, not the organization's name. As a result, the Claude Desktop sign-in screen can't show the organization's name until the app has downloaded the configuration. Releases before Claude Desktop 2.7032.0 ignore the switch.